# Briefing: "Claude & the self-driving company" at Code w/ Claude 2026

**What it is.** "Claude & the self-driving company" is a session from Code w/ Claude 2026, listed on claude.com. Its subject is making company operations fully legible to Claude, meaning that Claude can read what goes on across the business.

**The record it describes.** The session's description calls for a "single append-only log of all unstructured activity." An append-only log is a record that grows by adding new entries, while earlier entries stay as they were written. Unstructured activity is work that happens in free form instead of in the fixed fields of a form or table. Three kinds are named as examples:

- coding sessions
- Slack
- calls

All of this activity goes into one log.

**The role it gives Claude.** In the approach that the session presents, Claude guides three areas of company work:

- product roadmaps
- project planning
- coordination

According to the description, Claude does this guiding "with real authority."

**How to read the claim.** These points are the session's own account of an approach to running a company. Its listing refers to Claude in general and names no particular model version.